A nightly script at a shipping company submits a BigQuery job, and sometimes the network drops before a reply arrives. The on-call developer wants to retry without running the work twice. The bigquery-api skill of the bigquery plugin (anthropics/claude-tag-plugins) says `jobs.insert` (`POST /projects/{p}/jobs`) is idempotent, meaning safe to repeat, only if the request supplies `jobReference.jobId`. The body has this shape:

```
{"configuration":{...},"jobReference":{"projectId","jobId","location"}}
```

Retrying with the same `jobId` returns the existing job instead of creating a duplicate, so the developer picks the ID himself and reuses it on every attempt. Two other calls lack this guarantee: `jobs.query` and the streaming insert `insertAll` are not idempotent. `insertAll` does accept a per-row `insertId`, but that gives best-effort deduplication only.